**Q: I'm connecting my MCP server to another system that expects ordinary JSON back and can't deal with a stream of messages. Is there a setting for that?**

There is: pass `json_response=True` to the `FastMCP` constructor. A Model Context Protocol (MCP) server on the StreamableHTTP transport then answers POST requests with the final result as plain JSON, with no series of SSE messages.

Integrating with systems that expect plain JSON is one of three cases the flag fits. The others are when you don't need streaming responses and when you prefer simpler, non-streaming HTTP responses. The cost is that clients get no intermediate progress messages or log statements while the tool executes.